A trace link for a Claude Managed Agents session has the form `https://platform.claude.com/workspaces/<workspace>/agents/sessions/<session ID>`. The `<workspace>` segment is `default` when the API key is in the Default workspace. For a key in any other workspace, the segment is that workspace's ID. This PHP line prints the link for a session object `$session` created with a Default-workspace key.

```php
echo "Trace: https://platform.claude.com/workspaces/default/agents/sessions/{$session->id}\n";
```